**Code review flagged my `actor.type` check as dead code. Should it stay?**

*I'm reading Claude Academy enrollments from the Admin API, and so far I've only seen `user_actor`.*

Keep it. The `actor` object identifies whose enrollment it is, and Anthropic can add types of actor. Today's results therefore don't guarantee that every future record has the same shape. Confirm that `actor.type` is `user_actor` before you read the actor's other fields, such as `user_id` or `email_address`. In the Python SDK:

```python
enrollments = client.organization.academy.enrollments.list(
    order_by="updated_at", order="asc", limit=1000
)

for enrollment in enrollments:
    if enrollment.actor.type == "user_actor":
        print(enrollment.actor.user_id)
```

The endpoint is available to Claude Enterprise organizations, except those with HIPAA readiness enabled.